Veterinary clinics dictate visit notes into a charting app, and one clinic group asks to keep the safety data from its Claude traffic in a storage bucket of its own. Before promising anything, the app's developer needs to know which API those requests must use.

The feature is Enterprise Frontier Safeguards (EFS), which lets eligible customers use supported models with their safety data in a bucket that the vendor or the customer holds. For customer traffic, EFS has one listed API, the Messages API, and its status is beta. Both points hold on all five platforms: the Claude API, Amazon Bedrock (bedrock-runtime), Claude Platform on AWS, Claude Models on Google Cloud (Anthropic managed) and Claude Models on Google Cloud (Google managed). The developer therefore sends the clinic group's requests through the Messages API and describes the offering as beta. The company also needs Anthropic's approval to offer EFS.